**Q: Before I build a dashboard on the Claude Agent SDK email agent demo, what does its UI state layer give me out of the box? I'm mostly worried about losing data between sessions.**

Data survives across sessions, because the state is persistent. The UI State and Components System in the email agent demo (anthropics/claude-agent-sdk-demos) also provides:

- Real-time updates: changes propagate over WebSocket.
- Type safety: full TypeScript support with generics.
- Hot reload: templates reload automatically when their files change.
- An audit trail: all state changes are logged to JSONL.
- Interactive components: the UI can trigger actions.
- Separation of concerns: state is independent of presentation.

That last point means actions and listeners update the data while React components visualize it.